# Briefing: three situations to handle in Zoom Video SDK for Web rendering

The video-rendering guide in the Zoom plugin for Claude covers three situations that go beyond a single `stream.attachVideo(userId, quality)` call. In the code below, `client` is the SDK client and `stream` is its media stream.

**Joining a session in progress.** Participants who already have video on when you join produce no `peer-video-state-change` events for your app, so their video must be rendered by hand. The guide's routine runs once you have joined and started your own video. It pauses for 500 ms while the participant list fills, then goes through `client.getAllUser()`. Your own `userId` is passed over, and each remaining person with `bVideoOn` set to true gets an `attachVideo()` call.

**Switching quality on a video already shown.** The guide's method is to re-attach. It picks the new level from the number of users with `bVideoOn`, then does the following for each of them before clearing the container and appending the new element:

```javascript
await stream.detachVideo(participant.userId);
const element = await stream.attachVideo(participant.userId, quality);
```

**Going to HD.** The 720P and 1080P levels depend on WebRTC mode, which is switched on during initialization with the `webrtc` option. Device support is a second matter, and `stream.isSupportHDVideo()` tests for it. The guide's example attaches at 720P after initialization and runs the device test before attaching at 1080P:

```javascript
await client.init('en-US', 'Global', {
  patchJsMedia: true,
  webrtc: true,
});

const element = await stream.attachVideo(userId, VideoQuality.Video_720P);

if (stream.isSupportHDVideo()) {
  const hdElement = await stream.attachVideo(userId, VideoQuality.Video_1080P);
}
```

All three situations rely on `attachVideo()`. The guide forbids `renderVideo()` because that method is deprecated.